**Q: Okay, I've got Claude Code in plan mode, but I'm staring at an empty prompt. What should a request look like here, and what comes back?**

Describe the goal and the questions you want answered about it. Here is an example for Claude Code's plan mode, the mode in which Claude explores but can't edit files:

```
I need to add WebP conversion to our image upload pipeline. Figure out where in the pipeline it should happen, whether we need new dependencies, and how to approach it.
```

Given that prompt, Claude reads the relevant files, runs some web searches, and returns a plan of action. The request names one change and asks Claude to work out its location, its dependencies, and the approach.